March 31, 2027 is the date until which members of a HIPAA organization can add their work from the closed standalone Claude Science desktop app to Claude. The organization can let them do this without enabling the scientific research tools in Claude. In other words, turning on Claude Science, the beta feature that isn't HIPAA eligible, is not a requirement for bringing that work over.